**Q: We're taking our Claude Code workflow from one team to many. How much should be standardized, and how much left to each team?**

Anthropic's article "The path to an AI-native SDLC" advises keeping three things the same for all teams: the intent format (how you state what to build), the review policy and the approval gates. Inside those limits, teams choose how they work and can propose changes to the standard. Without one standard, the article notes, teams use different methods. It also advises recording what you learned where the whole company can use it, which means moving private laptop setups into shared skills, plugins and managed settings.